A request to the Claude API that authenticates with an empty key, although a valid login profile exists, is what results from setting `ANTHROPIC_API_KEY=""` before running the Anthropic CLI (`ant`). The empty variable wins its place in the precedence order just as a filled one does. The profile takes over once the stale variable, whether `ANTHROPIC_API_KEY` or `ANTHROPIC_AUTH_TOKEN`, is unset. Per command, that is written `env -u ANTHROPIC_API_KEY -u ANTHROPIC_AUTH_TOKEN ant ...`.